After one badly formatted reply halted an overnight inventory job and every step that depended on it, an operations manager at a grocery distributor asked his engineers for a fix. He also worried that forcing a rigid format might make the model worse at its work.

His incident matches the rationale that Anthropic gave for structured outputs on the Claude Developer Platform: for applications and agents in production, a single error in data formatting can cause cascading failures. Anthropic says the feature solves this by guaranteeing that the response matches the exact structure the developer defines, and that it does so "without any impact to model performance." The engineers define that structure with a JSON schema in the API request or with tool specifications. Anthropic made these claims on November 14, 2025, when the feature launched for Claude Sonnet 4.5 and Opus 4.1.